# How to pick scopes for an Enterprise Admin API key that changes things

These steps apply when an integration both modifies and inspects a Claude Enterprise organization through an Enterprise Admin API key. A scope is a named permission that is selected on the key.

**Step 1: List every API the integration calls.** A single key can carry scopes from more than one API. A tool that pulls cost reports and checks members' spend limits can hold `read:analytics` and `read:spend_limits` on the same key.

**Step 2: Select the write or delete scope for each change.** Uploading a plugin version, for example, calls for `write:plugins`.

**Step 3: Add the read scope wherever the integration also reads.** Write and delete scopes leave read endpoints uncovered. A plugin publisher that reads plugins and their settings before uploading needs `read:plugins` next to `write:plugins`.

**Step 4: Skip the extra read scope for the IP allowlist.** `write:ip_allowlist` is the single exception to step 3, because it lets the key both read and replace the organization's IP allowlist. The IP allowlist endpoints are in beta.

**Step 5: Check for actions that need two write scopes.** Giving someone the `managed` role, whether through a role change or an invite, takes `write:members` and `write:rbac_groups` together. Assigning groups on an invite takes that same pair.

A provisioning script that looks up members, invites people into groups, and replaces the allowlist could end up with this selection:

```
read:members
write:members
write:rbac_groups
write:ip_allowlist
```